Every quarter, Olumide, an operations analyst at a logistics firm, reports how many agent memory containers his team created during that period. He wants only that window in his results and needs to know whether something created at the exact cutoff is counted.

The `anthropic_beta_memory_stores` data source in the Anthropic Terraform provider (public beta) lists memory stores and accepts two optional String arguments for this. `created_at_gte` returns only stores created at or after the given time. `created_at_lte` returns only stores created at or before the given time. Both bounds are inclusive, so a store created exactly at either edge appears in the list.

```hcl
data "anthropic_beta_memory_stores" "quarter" {
  created_at_gte = var.quarter_start
  created_at_lte = var.quarter_end
}
```

Since each argument is optional, Olumide can also set just one of them and leave the other end open.